**Why validation calls a private repository "not found"**

If plugin marketplace validation in a Claude Enterprise organization reports an existing private GitHub repository as not found, the cause is that `validate_repository` reads it without signing in. Uploading a `.zip` to `validate_archive` avoids that for the marketplace directory itself, but plugin sources located elsewhere on GitHub are still read anonymously by either Plugins API endpoint, so private ones also come back as not found. Another possible outcome is a finding that GitHub wants a sign-in, and its report code is `marketplace_repo_sign_in_required`.